The portfolio-rebalance-review skill, part of Anthropic's Claude for Financial Advisors plugin, instructs Claude to attach a governing reference to every drift, risk and concentration figure it reports. A governing reference is the standard a figure is measured against, such as a band in the client's IPS (investment policy statement). Claude is told to name that reference once, worded exactly as the drift analysis's Data Note labels it. The identical string then accompanies the figure in the Step 2 drift tables, the Step 5 memo and the Step 6 Executive Summary.